A platform lead at a logistics company keeps getting tangled Zoom questions from her developers, each one mixing meetings, authentication and event handling. She wants a predictable way to send every question to the right specialist guidance.

The partner-built Zoom plugin in Anthropic's knowledge-work-plugins GitHub repository has a routing implementation reference for its `zoom-general` skill. It gives a concrete TypeScript model for passing a complex developer query from `zoom-general` to specialized Zoom skills.

The model assumes a Node.js 18+ runtime and TypeScript 5+. Its input is a free-form developer prompt. Its output is a deterministic handoff contract that holds a primary skill, chained skills (supporting skills added alongside the primary), a rationale, and follow-up questions if they are required. Because the same normalized prompt should always route the same way, she can test the behavior with fixed prompts.